The content gap analysis methodology in the competitive-brief skill, from the marketing plugin in Anthropic's knowledge-work-plugins repository, uses two tables. The Content Audit Comparison maps each topic or theme to the content that each company has on it and flags the row as a gap, an opportunity or parity. The Content Type Coverage table marks Y or N per company for blog posts, case studies, ebooks/whitepapers, webinars, podcast, video content, interactive tools and templates/resources.